**`usage.iterations` and the cost of on-demand compaction**

`usage.iterations` is the response field where the Claude Messages API reports the summarization call made for on-demand compaction, a beta feature that uses the `compact-2026-09-04` header. A request carrying `"compaction": {"type": "summarize"}` returns a summary of the conversation, and the call that wrote it appears as the `compaction` entry in `usage.iterations`. That call is billed and rate-limited like any other request. Later requests send the returned `compaction` block back in place of the summarized messages, and doing so adds no compaction cost.